**The prompt cache as the hidden price of context changes on the Claude API**

Prompt caching lowers cost when a request begins with content already cached. Several techniques for shrinking an agent's context disturb that content, each in its own way.

| Action | Effect on the cache | How to limit it |
|---|---|---|
| Context editing clears old tool uses or thinking | Each pass rewrites the cached conversation | High trigger, a few large batches, `clear_at_least` |
| Client prunes tool results to one-line extracts | One cold miss per prune | Keep messages byte-identical between prunes |
| A step goes to a subagent (nested loop) | Fresh prefix, no cache shared with the parent | Weigh the cost before delegating |
| `system` or `tools` changes mid-conversation | The cache restarts | Apply to new conversations only, where the harness can |

The first row explains why context editing is a context-window tool and not a savings lever: in the run measured for Anthropic's platform docs, it cost more than it saved. The `clear_at_least` setting names the minimum a clear must remove. A smaller clear is skipped, so a cache write is paid only when enough is removed to justify it.

The second row holds only for models without the preserved-thinking check, a check that compares the conversation as sent. On those models, pruning at natural phase boundaries still works, whereas altering the array every turn causes a miss every turn. On models with the check, the prune invalidates every later thinking block.

The fourth row has the same additional hazard: on models that run the check, the in-flight history is left with invalid thinking blocks. Tools declared up front with `defer_loading` are the form of deferral that stays valid.